**I came across the Intercom listing in the Claude marketplace and assumed it only pulls in chat conversations. Am I right that tickets and customer records aren't part of it?**

No, it covers more than conversations. According to its Claude marketplace listing, the Intercom MCP Server gives AI tools access to three kinds of Intercom customer data: conversations, tickets and user data. Tickets are named explicitly, and user data sits beside them. The listing's tools include get_conversation and search_conversations for conversations, search_contacts and get_contact for contacts, and two more named search and fetch.